**`claude.googleapis.com` in place of `api.anthropic.com`**

On Claude Models on Google Cloud (Anthropic managed), `claude.googleapis.com` does the job that `https://api.anthropic.com` does for the Claude API. The host alone is not a complete base URL. For workspace-scoped routes, the base URL also carries your Google Cloud project, the `global` location and your workspace ID:

```text
https://claude.googleapis.com/v1/projects/{project}/locations/global/workspaces/{workspace}/invoke
```

Standard Claude API paths attach after `/invoke`, so the Messages API lives at `.../invoke/v1/messages`.